`fromEnv()`, called on `BedrockMantleBackend`, is what makes the Anthropic Java SDK look at its environment when calling Claude in Amazon Bedrock (the `bedrock-mantle` endpoint). Without that call, the Java SDK doesn't read the environment. With it, the region comes from the default AWS Region provider chain, which also checks the AWS config file and EC2 instance metadata.

```java
AnthropicClient client = AnthropicOkHttpClient.builder()
    .backend(BedrockMantleBackend.fromEnv())
    .build();
```

The other SDKs behave differently: given no region at client creation and no `AWS_REGION` variable, each of them tries `AWS_DEFAULT_REGION`.